Rosalind inherited a university research office's pipelines when a colleague left. They were all written for the older major version of the scheduler, Airflow 2.x, and the department now wants them on the newer one. She has never done the upgrade and would like help aimed at that specific move.

The Data Engineering plugin in the Claude plugin marketplace offers dedicated upgrade assistance for migrating pipelines from Apache Airflow 2.x to Airflow 3.x. Because the plugin brings pipeline authoring and Airflow management into the coding workflow, the migration help is available where Rosalind already edits her pipeline code. Airflow pipelines are written as DAGs, and the plugin's example request addresses one of them: "Help me migrate this DAG from Airflow 2 to 3". She can give that command for a first DAG and repeat it for each of the others.